Existing labels survive when you prepare an older Google Cloud KMS key for Claude's customer-managed encryption keys (CMEK) feature. The key needs one more label, `anthropic-org-<ORGANIZATION_UUID>` set to `true`, where the placeholder stands for your lowercase Anthropic organization ID. Without it, verification fails. To add this label and keep the others, fill in the key name, project ID, location and key ring name, then run `gcloud kms keys update` in the gcloud CLI:

```bash
gcloud kms keys update <your-key-name> \
  --project=<your-project-id> \
  --location=<region> \
  --keyring=<your-keyring-name> \
  --update-labels=anthropic-org-<ORGANIZATION_UUID>=true
```